**Q: What format are the dates in the plugin marketplace list, and why are the sync fields empty on some of my marketplaces?**

List Plugin Marketplaces (`GET /v1/organizations/plugin_marketplaces`, a beta Claude Plugins API endpoint for Claude Enterprise organizations without HIPAA readiness enabled) returns `created_at` and `last_sync_ended_at` as RFC 3339 timestamps, for example `2026-03-14T09:26:53.589793Z`. The `last_sync_read_sha` field is a commit SHA, such as `9fceb02d0ae598e95dc970b74767f19372d61af8`.

Both `last_sync_ended_at` and `last_sync_read_sha` are null when a marketplace isn't synchronized from a repository, as with a `manual` marketplace whose Plugins are uploaded. A repository-backed marketplace also has a null `last_sync_read_sha` until an attempt first reads the repository. If no synchronization has run on it yet, its `last_sync_ended_at` shows the creation time.